**Cowork folders reconnected without a prompt after an import**

After an automatic copy in Claude Desktop, Cowork may already be able to read and change files in the folders it used before the move, even though nobody was asked to confirm. The folders of Cowork projects and Cowork sessions are reconnected during the copy, and project descriptions carry over too. This behavior arrived in v5.1231.0, released 2026-11-10, and applies where the managed configuration key `claudeAiImport` is used with `automatic3pImport`.